**Average first-break turn: good enough for the baseline?** *I've replayed a slice of traffic for our preserved-thinking migration and computed a mean.*

Report the median and the range instead. The first-break turn is the turn at which a conversation's earlier `thinking` blocks stop matching what you send to the Claude API, and the baseline gives it in those two forms.

Two more figures go beside it. One is the share of conversations with a break, since preserved thinking is measured in conversations that keep their reasoning and per-request counts overstate the damage. The other is the slice's replayed-thinking coverage, meaning how much of the slice replayed thinking at all. "No changes recommended" rests on a slice that replayed thinking on most turns with nothing dropped.